An operations analyst, Dana, has been handed a bare document ID from a Claude project and asked three questions: what the file is called, which project holds it, and when it was added. Her plan was to message colleagues until someone recognized it.

One call to the Claude API compliance endpoint Get project document metadata answers all three. She requests `GET /v1/compliance/apps/projects/documents/{document_id}/metadata` with the ID in the path and reads four fields of the response:

- `id` is the project document identifier, a tagged ID.
- `claude_project_id` names the project that the document belongs to.
- `created_at` is the document creation timestamp, in date-time format, such as `2019-12-27T18:11:19.117Z`.
- `filename` is the document's filename.

All four are strings, and they arrive without the document's text, which this endpoint does not return.